Monday morning, a farmers' market chatbot starts failing on questions about vendors. The code hasn't changed. The vendor list was uploaded from PHP on Friday through Claude Platform's Files API with `expiresInSeconds: 86400`, a one-day lifetime, and its ID is still saved in `$savedId`:

```php
$message = $client->messages->create(
    model: 'claude-opus-5-6',
    maxTokens: 1024,
    messages: [['role' => 'user', 'content' => [
        ['type' => 'document', 'source' => ['type' => 'file', 'fileID' => $savedId]],
        ['type' => 'text', 'text' => 'Who sells honey?'],
    ]]],
);
```

A Messages API request that references an expired file fails, and this list expired on Saturday. Since an expiry can't be changed after upload, the chatbot uploads the list again with `$client->files->upload()` (Anthropic PHP SDK 0.43.0 or later, no beta header) and uses the new ID. Saving `expiresAt` next to the ID shows when the reference stops working.